**Glossary: expiry and logging terms for the Claude Files API**

**`expires_in_seconds`.** An optional form field sent with an upload to make the file expire automatically. It takes an integer no lower than 3,600 (1 hour) and no higher than 7,776,000 (90 days). A file uploaded without it lasts until `DELETE /v1/files/{file_id}` is called. The field is not a guaranteed-deletion control, since content may be held for a limited period for safety review before permanent deletion.

**`expires_at`.** The RFC 3339 timestamp that results, or `null` for a file with no expiration. It appears on every file object as long as the request omits the beta header `files-api-2025-04-14`. Requests that send the header do not get the field.

**Immutability.** After upload, a file's content, name and expiration are all fixed. A new version means uploading a new file and deleting the old one.

**Activity Feed.** The Compliance API's record of operations from the Claude Console, a CLI sign-in or a Developer API key. For files, it holds `platform_file_uploaded` (`POST /v1/files`), `platform_file_content_downloaded` (`GET /v1/files/{file_id}/content`) and `platform_file_deleted` (`DELETE /v1/files/{file_id}`). It skips list and metadata requests and records nothing while the Compliance API is off.

**AWS CloudTrail data events.** The logs to turn on for auditing Files API requests on Claude Platform on AWS.

**Data Access logs.** The part of Cloud Audit Logs to turn on for Claude Models on Google Cloud (Anthropic managed). They can miss actions taken in the Claude Console, which are covered by turning on the Compliance API and reading its Activity Feed.